"Stop requests and close Safety Cases" opens the five-step procedure for deleting an Enterprise Frontier Safeguards (EFS) customer's user profile that has a linked workspace on Claude Platform. The platform halts every request that carries the user profile ID. It then has the customer respond to open Safety Cases and waits until those cases close. Archiving the linked workspace comes later in the procedure because it detaches the bucket, after which Anthropic might not read a response.